Cutting off production's federated Claude API access should not disturb staging, and the reverse holds as well. For workloads on Cloud Run, Cloud Functions, App Engine, Compute Engine or GKE that authenticate to Anthropic with Google identity tokens through Workload Identity Federation (WIF), this isolation comes from how the rules are laid out. All environments can share the single Google issuer, `https://accounts.google.com`, but each one gets its own dedicated federation rule that can be revoked alone.